**Decision guide: choosing a skill in AI Visibility - Automations.app**

The AI Visibility - Automations.app plugin in the Claude marketplace on claude.com splits the study of brand visibility in AI answers into separate skills. Four of them are matched here to the question that each one fits, using the plugin listing's descriptions.

**"We need a reference point for how visible our brand is across assistants."**
Choose `ai-visibility-baseline`. Given sampled prompts and captured responses, it defines a brand visibility baseline that covers multiple assistants and that the listing describes as defensible.

**"Our name turns up in the answers, but does each appearance count?"**
Choose `ai-visibility-entity-mentions`. This skill classifies mentions of an entity and separates inclusion in a shortlist from an incidental match.

**"Where in the answer were we recommended?"**
Choose `ai-visibility-answer-position`. It classifies recommendation placement that has been documented. It is the wrong choice for anyone seeking a universal AI ranking, because the skill does not claim one.

**"How do we compare with particular rivals?"**
Choose `ai-visibility-competitor-gap`. The competitors are named, and the comparison runs on the same prompt panel, meaning one common set of prompts. The output is a set of gaps for which there is evidence. The skill does not invent market share.

Two of these four skills come with a stated limit on what they will conclude. `ai-visibility-answer-position` makes no universal ranking claim, and `ai-visibility-competitor-gap` produces no invented market share figure. A question that asks for either result falls outside what the listing says those skills do.